**Q: My Claude Code plugin's hook runs a shell command and needs a value the user configured. `${user_config.*}` is refused there. What should I do instead?**

Two routes work. The first is to change the hook to exec form and put the `${user_config.KEY}` reference in `args`, where Claude Code does substitute it. The second keeps the shell-form command and reads the value from the hook's environment, because every `userConfig` option is exported as `CLAUDE_PLUGIN_OPTION_<KEY>` with the key uppercased.

For the second route, the hook's command only launches the script:

```json
{
  "type": "command",
  "command": "\"${CLAUDE_PLUGIN_ROOT}\"/scripts/process.sh"
}
```

Inside `process.sh`, an option named `api_token` is available as `$CLAUDE_PLUGIN_OPTION_API_TOKEN`.